**Q: Our analyses differ a lot from one another, so a fixed report template in our Agent Skill feels too rigid. Do we have to choose between an exact template and none at all?**

There is a middle option. Where adaptation is useful, give Claude the template as a default, use placeholders that invite tailoring, and say that sections can change:

````markdown
Here is a sensible default format, but use your best judgment based on the analysis:

```markdown
# [Analysis Title]

## Executive summary
[Overview]

## Key findings
[Adapt sections based on what you discover]

## Recommendations
[Tailor to the specific context]
```

Adjust sections as needed for the specific analysis type.
````

The intro, the placeholders and the closing line all signal that the Skill's format is a starting point to fit to the case.